Tunnel tokens become readable to a forward proxy once an MCP tunnel image in Claude Enterprise trusts that proxy's certificate authority (CA). Yet an image can't go without the trust if the proxy intercepts TLS and inspects its connections. The rule that follows is to add the CA selectively. Decide first which connections get inspected, then build the forward proxy's CA into only the tunnel stack images that this inspection choice requires.